**`CLOUD_ML_REGION` and `VERTEX_REGION_CLAUDE_*`: fallback for malformed values**

`CLOUD_ML_REGION` and the per-model `VERTEX_REGION_CLAUDE_*` variables set regions for Claude Code on Google Cloud's Agent Platform (formerly Vertex AI). Claude Code treats either as unset when its value isn't shaped like a region or location name, such as a value with a slash, dot, or space. `CLOUD_ML_REGION` then falls back to `us-east5`. A `VERTEX_REGION_CLAUDE_*` variable falls back to the variable named in its row of the Claude Code environment variables reference, if there is one, and then to `CLOUD_ML_REGION`.